OpenTelemetry (OTel) tracing is a stable Claude Platform feature in which the Claude API and the Anthropic SDK record traces of their work. Three kinds of activity can be traced: Messages API requests, tool uses, and Managed Agents sessions. A trace is the full record of one request through a system. Developers view these traces in whatever observability platform they already run.